Compliance documentation is not finished after a single pass, because it requires continual maintenance and updating. For that reason, a startup founder should not handle compliance as a project that is completed once and closed. It belongs inside the regular development cycle as an ongoing workstream. This recommendation comes from the Launch stage chapter of Anthropic's Founder's Playbook for building an AI-native startup, which covers the phase that follows the MVP.